Preparing a lecture on enterprise computing, a business school instructor wants real categories of organization that would rather run an advanced AI model in their own buildings. She needs examples her students can picture.

In announcing Claude via AWS AI Factories, which puts an AWS-built and AWS-operated deployment of Claude in a customer's own data center, Anthropic named three. The first is chip makers protecting sensitive IP (intellectual property). The second is trading firms running a proprietary strategy. The third is national agencies that need sovereign infrastructure for cyber defense. Anthropic said all of these could benefit from running Claude on critical workloads. The instructor should present them as types of organization that Anthropic says could benefit, since they were offered as examples and not as named customers.